The Anthropic Computer Use Demo README recommends XGA resolution, 1024x768, to developers who implement computer use themselves. For displays with a higher resolution it gives three steps. The image is first scaled down to XGA. The model then interacts with this scaled version. Finally, the coordinates are mapped back to the original resolution proportionally.